**Claude Code JetBrains plugin: installed but not working**

The Claude Code plugin for JetBrains IDEs can be installed while its features still fail to appear. Four checks address this. Make sure you are running Claude Code from the project root directory. Confirm in the IDE settings that the plugin is enabled. Restart the IDE completely, which may need to be done several times. If you use JetBrains Remote Development, verify that the plugin is installed on the remote host.